# Worked example: the CameraControlManager class in the Zoom plugin

The Zoom plugin's Windows Meeting SDK guide (anthropics/knowledge-work-plugins) includes `CameraControlManager`, a class that manages remote camera control from request to release. It derives from `IMeetingVideoCtrlEvent`, the SDK's video event interface, and stores two pointers: `m_videoCtrl` for the video controller and `m_currentCameraHelper` for the camera being controlled.

**Registration.** The class subscribes itself to video callbacks:

```cpp
m_videoCtrl = meetingService->GetMeetingVideoController();
if (m_videoCtrl) {
    m_videoCtrl->SetEvent(this);
}
```

**Asking for control.** The helper is fetched per target user. Null means the user was not found or lacks a controllable camera, so the method returns. Existing control is used immediately, and otherwise a request is sent.

```cpp
m_currentCameraHelper = m_videoCtrl->GetMeetingCameraHelper(targetUserId);
if (!m_currentCameraHelper) {
    return;
}
if (m_currentCameraHelper->CanControlCamera()) {
    OnCameraControlGranted();
} else {
    m_currentCameraHelper->RequestControlRemoteCamera();
}
```

`OnCameraControlGranted()` is the class's own method, which calls `TurnLeft(30)` and `TurnUp(20)` on the helper.

**Receiving the answer.** After a request, movement waits for `onCameraControlRequestResult(userId, result)`. Approval is the only result that moves the camera:

```cpp
if (result == CameraControlRequestResult_Approve) {
    OnCameraControlGranted();
} else {
    m_currentCameraHelper = nullptr;
}
```

**Letting go.** `ReleaseCameraControl()` calls `GiveUpControlRemoteCamera()` on the stored helper and then resets the pointer to `nullptr`.

**The opposite direction.** When someone else asks to control the local camera, the request arrives in `onCameraControlRequestReceived(userId, requestType, pHandler)`. This example approves automatically, calling `pHandler->Approve()` whenever `requestType` is `CameraControlRequestType_RequestControl`.